**Keeping a leaked `basket_id` from granting access**

Google Doc IDs appear in URLs and browser history, yet seeing one grants nothing, because an access control list decides who gets in. An authenticated MCP server should work the same way: validate the pair `(id, auth_context)` on each call so that holding the ID is not enough. Otherwise an identifier sitting in chat history could act as an unauthenticated capability. SEP-2567, the Model Context Protocol proposal created 2026-03-11, gives this guidance for explicit state handles.